On election night, a local radio station's Ruby tool for drafting result bulletins starts failing. The producer wants to know whether the station is sending too many requests or the Claude API is overloaded, and the developer's regex over error message text gives no clear answer.

The Anthropic Ruby SDK classifies these failures already. `Anthropic::Errors::APIStatusError` exposes a `.type` field for programmatic error classification, and it returns Symbols such as `:rate_limit_error` and `:overloaded_error`:

```ruby
begin
  client.messages.create(
    model: :"claude-opus-5-6",
    max_tokens: 16000,
    messages: [{ role: "user", content: results }]
  )
rescue Anthropic::Errors::APIStatusError => e
  case e.type
  when :rate_limit_error then puts "Rate limited"
  when :overloaded_error then puts "API overloaded"
  else puts "Other error: #{e.type}"
  end
end
```

Those two Symbols are not the only possible values, so the `else` branch stays. The regex can go, and the producer's screen now names which failure occurred.